`compare-email-campaigns` is a skill included in Email Marketing for GoHighLevel, a MakeBox plugin listed in the Claude marketplace. It sets two or more email campaigns against each other on opens, clicks, unsubscribes and bounces. According to its description, the skill will "say honestly whether the difference means something."